**Why do my hybrid search hits have a score while the vector and keyword hits don't? And where did `_id` go?**

Both come from the shared Python projection helper in the MongoDB Atlas cookbook for Claude Managed Agents:

```python
def _project_stage(with_score: bool = False) -> dict:
    proj: dict[str, Any] = {f: 1 for f in PROJECT_FIELDS}
    proj["_id"] = 0
    if with_score:
        proj["score"] = {"$meta": "score"}
    return {"$project": proj}
```

The vector, full-text and hybrid builders all end with this stage. It includes the fields configured in `PROJECT_FIELDS` and sets `_id` to 0. A raw MongoDB ObjectId is not JSON-serializable, which matters when results go back to the agent as JSON. Only the hybrid builder, `build_rank_fusion_pipeline`, passes `with_score=True`, so only its results carry `score`.